`system` and `tools` are the Messages API request fields to treat carefully during a migration to Claude Opus 5.6. When a migration step changes either one, apply that change in new conversations. Applying it in a conversation that is already running is possible, but you might need to drop the failing blocks. SDK spellings differ: Ruby uses `system_`, while C# and Go use `System` and `Tools`.